# Troubleshooting: an MCP server is missing in a Claude Code cloud session

**Symptom.** An MCP server that works in Claude Code on your machine isn't available in a cloud session.

**Cause 1: the server was added at local or user scope.** At the default local scope, and at the user scope, `claude mcp add` writes to `~/.claude.json` on your machine. A cloud session starts from a fresh clone of the repository and never sees that file. Add the server again from the repository root, this time using `claude mcp add --scope project`. That scope writes the repo's `.mcp.json`.

**Cause 2: `.mcp.json` exists but isn't committed.** Only what is in the repository arrives in the clone. Commit the file, as with any configuration you want cloud sessions to have.

**Cause 3: the session has more than one repository.** Claude Code finds `.mcp.json` from the session's working directory. Its servers load if the session started with one repository and none was added since.

**Cause 4: this kind of session doesn't load them.** Claude Tag sessions are an exception to `.mcp.json` loading. So are the sessions that load less repository configuration: cloud threads in a project, PR Steward sessions and Approvals classifier runs.

**Related sign.** A cloud thread in a project is missing more than MCP servers. It also starts without the hooks and permission rules from `.claude/settings.json`, and it can skip skills, agents and commands. If several of those are absent together, check whether you are in a project thread.